Dive computers record each descent in a packed format that looks like gibberish when opened as text. A developer making a logbook app for scuba clubs wants an agent to examine these recordings, and she is about to write a converter that turns every one into text first.

Mounting in Claude Managed Agents is not limited to text. Binary files can be placed in a session's sandbox like any other file, and the agent can process them with appropriate tools. Managed Agents is in beta and uses the `managed-agents-2026-04-01` header.

She uploads a recording through the Files API, then adds this entry to the session's `resources` array in the Python SDK, where `file` is the upload result:

```python
{"type": "file", "file_id": file.id, "mount_path": "/dive_042.bin"}
```

The agent finds the recording at `/mnt/session/uploads/dive_042.bin`. Whether it can make sense of the bytes depends on having tools suited to that format.